Don't delete a bucket or revoke Anthropic's access just because the last workspace has left it. Such a bucket has to be kept with that access intact, and its External Storage (Anthropic's record of the bucket in the Admin API) reports `draining`. The status for a bucket with at least one workspace set to use it is `active`. That status can appear ahead of the first objects, so it isn't evidence that anything was stored. Both statuses belong to customer-owned storage in the Enterprise Frontier Safeguards (EFS) beta.